`session.thread_idled` is the Claude Managed Agents webhook (beta) for an agent in a multiagent interaction that is waiting for input. It differs from `session.thread_terminated`, which a subagent does not trigger by completing its work: a finished subagent goes `idle`, not `terminated`. Advisor threads, opened when the session's advisor is consulted, behave differently and terminate once the consultation completes.